The business-pulse skill in Anthropic's Small Business plugin rates cash runway, measured in months, with three default bands under Cash & Finance. A runway of 6 months or more is green, 3–6 months is yellow, and anything under 3 months is red. The green cutoff is marked `# TODO: confirm with owner` in `thresholds.md`, meaning the owner is expected to confirm it.